Beta headers are how Claude Platform lets a developer use an experimental feature or a new model capability ahead of its arrival in the standard API. On-demand compaction shows the pattern. The feature, in which a Messages API request with the `compaction` parameter returns a conversation summary in place of a reply, is still in beta on select models. A request enables it by sending the beta header `compact-2026-09-04`.